# Two changelog workflows compared

The contributor guide `CLAUDE.md` in the anthropics/anthropic-sdk-typescript repository describes two ways a changelog gets written. Which one applies depends on whether the file `.version-manifest.json` exists.

| | With `.version-manifest.json` | Without it |
|---|---|---|
| Input to `CHANGELOG.md` | Entry files that PRs add to `.changelog/` | Commit subjects |
| Duty of each PR | Add an entry or carry the `skip-changelog` label, or CI fails | No entry files are described |
| Role of release automation | Moves entries into `CHANGELOG.md` when it sets the version | Writes `CHANGELOG.md` and the version files |
| Editing `CHANGELOG.md` by hand | Not done | Overwritten, or conflicts with the release PR |
| What marks a break | Only a `!` in an entry's subject, since a footer in the entry's body has no effect | A `!` or a `BREAKING CHANGE:` footer |

In the first workflow, an entry is a new file with any name. It opens with a Conventional Commits subject line, and it can continue with a blank line and a Markdown body. A maintainer chooses the next release's version by adding `.changelog/version`, which holds one line with a version higher than the current one:

```
2.0.0
```

A PR that adds only that file needs no entry.

Some rules hold in both workflows. Release automation writes the version, so nobody edits it by hand. Commit subjects and PR titles follow Conventional Commits, with prefixes such as `feat(scope):`, `fix(scope):`, `chore` and `docs`. Marking a release as breaking means a major version, or a minor one below 1.0, and only a maintainer adds the marker.